**Prompts instead of the classifier when planning**

If you run Claude Code through Amazon Bedrock, another cloud provider, or a Claude apps gateway, plan mode may ask you to approve shell commands that the auto mode classifier model would have reviewed. The same goes for the VS Code extension when VS Code's telemetry setting is off, and for sessions in which feature-flag fetching is disabled by an environment variable set outside the repository's settings files. This plan mode change applies from February 16, 2027, needs v2.1.348 or later, and has exemptions, including entry straight from auto mode.